An `mcp_toolset` entry in an agent's `tools` array refers to an MCP server that the same agent declares in `mcp_servers`. Its `mcp_server_name` matches that server's `name`. In Claude Managed Agents (beta, `managed-agents-2026-04-01`) it can share the array with `agent_toolset_20260401`. The `auto` permission policy shown below can pause a call for your approval, and you should answer `deny` when nobody is watching the run.

```json
"tools": [
  {
    "type": "agent_toolset_20260401",
    "default_config": { "permission_policy": { "type": "auto" } },
    "configs": [
      { "name": "web_fetch", "enabled": false },
      { "name": "web_search", "enabled": false }
    ]
  },
  { "type": "mcp_toolset", "mcp_server_name": "my-tools" }
]
```